**`NODE_EXTRA_CA_CERTS`, `SSL_CERT_FILE` and `REQUESTS_CA_BUNDLE` behind the Agent Proxy**

These environment variables point programs other than git, such as Claude Code, at the certificate authorities (CAs) of the self-hosted Agent Proxy, which is in public beta. On each Claude Code self-hosted runner, `NODE_EXTRA_CA_CERTS` names a file that contains the proxy's CA certificates. `SSL_CERT_FILE` and `REQUESTS_CA_BUNDLE` both name the whole system CA bundle with the proxy's CA certificates added. A runner that sets `GIT_SSL_CAINFO` or `http.sslCAInfo` also needs the interception CA added to the file that setting names.